A podcast producer who writes small Ruby tools wants one that sends episode notes to Claude and gets back a short blurb. She is starting from an empty folder and doesn't know which library to add or how to launch the script with it.

For the Claude API, the Anthropic Ruby SDK ships as a gem named `anthropic`. In a new project directory, `bundle init` sets the project up and `bundle add anthropic` adds the gem.

```bash
mkdir claude-quickstart && cd claude-quickstart
bundle init
bundle add anthropic
```

The script loads the SDK on its first line, using the same name as the gem:

```ruby
require "anthropic"

client = Anthropic::Client.new
```

If the file is called `quickstart.rb`, she runs it through Bundler with this command:

```bash
bundle exec ruby quickstart.rb
```